A smart-thermostat company attached a reviewer and a test agent to its engineering lead agent, and left the lead's prompt at "You are a helpful engineer." Nowhere has the developer said who should get which job, or how a refactor touching sixty files should be handled.

Those instructions belong in the `system` prompt of the coordinator, which is the delegating agent in a Claude Managed Agents (beta) multiagent session. The prompt covers two things: whom to delegate to, and when to start a workflow run (a dynamic workflow, suited to work with many pieces). As a Python argument to `client.beta.agents.create()`:

```python
system="You coordinate engineering work. Delegate code review to the reviewer and test writing to the test agent. For a change across many files, start a workflow run that reviews them in parallel.",
```

The prompt can also say how many helpers to use at once, what the coordinator keeps for itself, and what is too small to delegate.